The seo-ai-visibility skill, one of the skills in Anthropic's Small Business plugin, comes with an audit checklist for judging how visible a website is to search and to AI. The plugin lives in the GitHub repository anthropics/knowledge-work-plugins. The checklist covers everything to check on a crawl and how to rank what comes back. No connector is required: the audit works on any public website, and its method is to fetch the pages, read the HTML and record what is there.